**Product surfaces in the Claude API's beta organization Analytics reference**

The beta organization Analytics API labels activity by the product surface where it took place. The type `BetaAnalyticsProductFilter` lists the publicly documented surfaces and has 10 values in all, among them `"chat"`, `"chat_cowork_unified"` and `"claude-tag"`. The value `claude-tag` stands for Claude Tag, the Claude product in Slack.

Several values carry attribution rules that decide where usage is counted.

`chat_cowork_unified` refers to Chat and Cowork unified, which is Cowork's features inside claude.ai chat. When a member has it turned on, that member's chat and Cowork usage is reported under `chat_cowork_unified` instead of under `chat` or `cowork`. The value is accepted as a filter only where Chat and Cowork unified is available.

`claude_meetings` covers work that Claude Meetings runs for the organization rather than for a user account. It does not hold all such work: some of it is reported under `claude_code`, including work from before the organization's reports began to show `claude_meetings`. Other Claude Meetings usage falls outside the value entirely. When Claude uses a member's connectors in a meeting, for example, the usage is reported as that member's own.

`science` is Claude Science. Use of the Claude Science plugin in chat and Cowork can be reported under `chat`, `cowork` or `chat_cowork_unified` instead, so the `science` value may not include it. For per-person figures, the `BetaAnalyticsScienceMetrics` object holds Claude Science activity metrics for a single user on a given day.